# FAQ: fixed-interval loops and cron tasks in Claude Code

A fixed-interval loop is a session-scoped task that repeats a prompt on a set schedule within a Claude Code session, as in `/loop 5m check the deploy`.

**Why do my `/loop 5m` runs arrive slightly sooner than every five minutes?**
`/loop 5m` creates the schedule `*/5 * * * *`. Other recurring tasks are delayed by jitter, the offset that spreads API calls across sessions, but this one isn't. Each run begins 15 seconds sooner instead, 4 minutes 45 seconds after the previous one. At a full five minutes, a five-minute prompt cache would already have expired.

**What does `*/5` mean, and what else can a field contain?**
It is a step value. The `CronCreate` tool reads standard 5-field expressions in the order `minute hour day-of-month month day-of-week`. Any field can hold a wildcard (`*`), a single value (`5`), a step (`*/15`), a range (`1-5`) or a comma-separated list (`1,15,30`). `L`, `W`, `?` and names like `MON` or `JAN` aren't supported.

**I upgraded Claude Code, so why did my loop end after a week?**
Recurring tasks expired after 7 days before v2.1.330 and now expire after 30. The limit follows the version on which the task was created, so a fixed-interval loop or other recurring task from an earlier version keeps its 7 days.

**Where is a task stored when I ask Claude to keep it across sessions?**
With feature-flag fetching off, it goes in `.claude/scheduled_tasks.json` in the project. If that file or the `.claude` directory is a symlink, you get an error.

**Will that saved task run in my new worktree?**
To run it in another folder, create it again there.